**A prototype on a thin budget**

Two founders are prototyping a marketplace feature that tags thousands of secondhand furniture listings by style and material. They change the design daily, have little money, and want tags to appear as soon as a seller uploads a listing.

Their project matches the efficiency-first approach on Claude Platform: start with Claude Haiku 5.5 and upgrade only for specific capability gaps. It allows quick iteration and lower development costs, and it is often sufficient for many common applications.

The approach is best for:

- Initial prototyping and development
- Applications with tight latency requirements
- Cost-sensitive implementations
- High-volume, straightforward tasks

The furniture tagger fits all four. The founders implement it with Claude Haiku 5.5, test it thoroughly on their listings, and evaluate whether the tags meet their requirements before they consider another model.